The `timeout` option of the Anthropic Ruby SDK sets how many seconds a request to the Claude API may take. Without it, non-streaming requests time out after 10 minutes. Passing it to the client constructor changes the default for all requests, and placing it in `request_options` changes it for a single call.

```ruby
anthropic = Anthropic::Client.new(timeout: 20) # all requests: 20 seconds

anthropic.messages.create(
  max_tokens: 1024,
  messages: [{role: "user", content: "Hello, Claude"}],
  model: :"claude-opus-5-6",
  request_options: {timeout: 5} # this request only: 5 seconds
)
```